# Side by side: Claude Fable 5.1 and Claude Fable 5.2

In Python, the model ID changes in one line, although the move also has breaking changes to review:

```python
model = "claude-fable-5-1"  # Before
model = "claude-fable-5-2"  # After
```

This table compares prices (USD per million tokens) and one prompting habit.

| | Claude Fable 5.1 | Claude Fable 5.2 |
| --- | --- | --- |
| Input | $10 | $8 |
| Output | $50 | $40 |
| Cache read multiplier | 0.025 times base input | 0.025 times base input |
| "Answer directly without deliberating" | Usually followed | Didn't stop thinking at `medium` effort and above, in Anthropic's testing |

**Prices.** The Mythos models mirror these columns: Claude Mythos 5.1 costs what Claude Fable 5.1 costs, and Claude Mythos 5.2 matches Claude Fable 5.2. Applied to an $8 base, the multiplier makes prompt cache reads (hits and refreshes) $0.20 per million tokens on the two 5.2 models. Their cache writes cost $10 for the 5-minute duration and $16 for the 1-hour duration.

**Thinking.** Effort is the parameter that controls how deeply the model thinks. From `high` upward, Claude Fable 5.2 thinks ahead of nearly every reply. When easy requests take too long or cost too much, drop the effort level for those turns, because a prompt line asking for less thought didn't work at `medium` and above in Anthropic's testing.

**Coding prompts.** Check what a carried-over prompt says about code ownership. On small coding tasks in Anthropic's tests, Claude Fable 5.2 with no word on ownership tended to extend the existing structure and to flag neighboring problems rather than repair them.